**`SELF_SIGNED_CERT_IN_CHAIN` on `/login` to our Claude apps gateway. Fix?**

That error, like "Could not verify the gateway's TLS certificate", means the gateway's TLS chain is signed by a private certificate authority (CA) that isn't in the trust store of the host running the Claude Code CLI.

Which fix you need depends on where the CA is installed. If it is in the OS trust store, get developers onto a current runtime, since Claude Code reads that store by default on the native binary and on Node 22.15 or later. If it isn't, set `NODE_EXTRA_CA_CERTS` to the CA certificate PEM before launching Claude Code. Trusting the CA doesn't remove the fingerprint prompt: developers still see it the first time they connect to the gateway.